**Tired of pasting my ant token into curl commands**

*Every time I test the Claude API, I print my access token with the `ant` CLI, copy it, and paste it into the curl header by hand. There has to be a way to let the shell do that in a script, right?*

Use command substitution, the `$(...)` shell syntax that runs a command and inserts its output in place. Add this header argument to your `curl` request:

```bash
-H "Authorization: Bearer $(ant auth print-credentials --access-token)"
```

The shell runs `ant auth print-credentials --access-token` first, then passes the printed token to `curl` inside the `Authorization` header. That command uses your active profile's token and refreshes it when it is expired or nearly expired.